Every morning a roofing contractor faces a long list of new government notices, and nearly all of them are irrelevant. He wants to see only the handful that deserve his time.

The grant-rfp-writer skill in Anthropic's Small Business plugin screens a daily feed before anything reaches the owner, on the premise that almost none of a daily feed is for any given business. Its reference file `opportunity_sources.md` sets six checks in order, cheapest first:

1. Eligibility category: entity type and set-aside status. This kills most of the list instantly.
2. NAICS or program area: whether this is the work the organization does.
3. Geography: place of performance or service area.
4. Dollar size: measured against realistic capacity, both floor and ceiling.
5. Deadline feasibility.
6. Incumbent presence.

The roofer reads only what survives all six.